`directoryRead` is a boolean setting of the `io.modelcontextprotocol/skills` extension, defined in SEP-2640, the Model Context Protocol (MCP) Skills Extension (Final, created 2026-04-23). Its default is `false`. Setting it to `true` in the server's `capabilities.extensions` announces that the server implements `resources/directory/read`, the method that lists a directory's direct children:

```json
{
  "capabilities": {
    "extensions": {
      "io.modelcontextprotocol/skills": {
        "directoryRead": true
      }
    }
  }
}
```

Clients MUST NOT call the method on a server that lacks this declaration.